**One of our customers wants different permissions for agents in different workspaces. Does the grant tell us which workspace a call comes from, and which product sent it?**

Yes to both. A Claude Managed Agents workload authorization grant is a short-lived JWT that Anthropic sends your OAuth authorization server (beta, available by request). Anthropic fills `workspace` with the ID of the workspace where the session runs, and sets `platform` to `managed_agents`:

```json
{
  "workspace": "wrkspc_01JwQvzr7rXLA5AGx3HKfFUJ",
  "platform": "managed_agents"
}
```

Your server can narrow access by `workspace` when it applies the customer's policy to the calling agent.